**The address forwards, and the test fails**

Aisha administers software for an architecture practice. She is adding the firm's drawing register to Claude Desktop on 3P as a managed MCP server, a connector that the organization deploys to every user's device. She entered the short address that colleagues pass around, which forwards to the real one. The connection test reports that redirects are not followed.

The fix is to put the server's final address in the entry's `url` field, including any trailing slash:

```json
[
  {
    "name": "drawing-register",
    "transport": "http",
    "url": "https://drawings.example.corp/mcp/"
  }
]
```

Updating the app covers only one narrow case. Claude Desktop 20.10192.0 or later follows an HTTP 307 or 308 redirect that changes nothing except a slash at the end of the address, and it follows no other redirect from an `http` server. Earlier versions follow no redirect from a managed server.